The setup component, which stores certificates for the Claude Enterprise MCP tunnel stack, has a blind spot on Argo CD when you bring your own certificate authority (CA): it can't check your CA or your domain against the tunnel. If it runs after the CA's Secret or `tunnel.domain` has changed, it can give running pods a certificate that the tunnel doesn't trust. Full syncs run the component unless `setup.skip` is `true` or you use your own server certificate, so with your own CA, set `setup.skip: true` after the first sync and sync again.